A data analyst asks Claude to save a blank placeholder file, zero bytes long, to a project workspace. The developer of the workspace's MCP connector has to decide what the server does when there is nothing to send.

Claude's file transfers, which use the experimental `io.modelcontextprotocol/files` extension, normally have the server answer the first tool call with upload targets, the URLs where Anthropic's servers send the bytes. A file whose `size` is 0 gets no target. If the tool's schema requires `digest`, the file's SHA-256, and the digest doesn't match, the server returns a result with `isError: true`.

When no file in the call needs a target, as with the analyst's lone placeholder, the server runs the tool and returns its result straight away. If the call also held a non-empty report with no `data`, only the report would get a target. The extension may change in breaking ways.